A game studio's Java server already has its own networking layer, and the engineer adding Claude-written character dialogue doesn't want OkHttp in the build. He needs to know which Claude API classes remain available without it.

Two artifacts of the Anthropic Java SDK divide the classes. `anthropic-java-core` contains the core SDK logic and has no dependency on OkHttp. It exposes `AnthropicClient`, `AnthropicClientAsync` and their implementation classes, all of which can work with any HTTP client. `anthropic-java-client-okhttp` depends on OkHttp and exposes `AnthropicOkHttpClient` and `AnthropicOkHttpClientAsync`.

For the game server, `anthropic-java-core` is the dependency to use. The engineer writes a class that implements the SDK's `HttpClient` interface and constructs `AnthropicClientImpl` or `AnthropicClientAsyncImpl` with it. He does not use `AnthropicOkHttpClient.builder()`, because that class comes from the OkHttp artifact he is leaving out.